A candle maker's nephew added a "Go to cart" link to the product cards that appear inside a Claude chat. Clicking it does nothing, although the same HTML works on an ordinary web page.

The cards are an MCP app widget, and its iframe sandbox blocks `window.open()` and `<a target="_blank">`. The messaging reference in Anthropic's `build-mcp-app` skill says `app.openLink({ url })` from `@modelcontextprotocol/ext-apps` is required for any outbound navigation. It opens the URL in a new browser tab through the host.

```js
await app.openLink({ url: "https://example.com/cart" });
```

For anchors already in the rendered HTML, he intercepts the click, cancels the default action and hands the address to the host:

```js
card.querySelector("a").addEventListener("click", (e) => {
  e.preventDefault();
  app.openLink({ url: e.currentTarget.href });
});
```